**Keep-tail compaction: where the check fails**

Keep-tail compaction summarizes the older turns of a conversation on the client and keeps the newest turns verbatim. On Claude models with preserved thinking, including Claude Mythos 5.2 and Claude Haiku 5.5, it fails the check on the kept turns. Their thinking blocks were produced with the full history present, and the summary no longer matches that history. The scheme has no append-only client-side form unless the application uses on-demand compaction, the Claude API beta `compact-2026-09-04`.